Three settings changes are scheduled for 4 p.m. on a pub-trivia question generator's live workspace, with a verification pass at 4:05 and sign-off at 4:15. The release manager expects each one to apply like a feature flag.

Changes around Enterprise Frontier Safeguards (EFS, in beta) take longer, and checks and the move to production should be planned around these times:

- A customer-managed key, an encryption key in the company's own key management service, takes up to a day to take effect on a workspace that already serves traffic.
- A change to Anthropic Human Review, the review of monitoring findings by a small Anthropic team, takes up to 2 hours to apply.
- Access Transparency, the record of Anthropic personnel accessing the data, starts recording within 2 hours of turning on.

The manager moves the review and recording checks past 6 p.m. and the key check to late the next afternoon.